**After a resumed turn ends in `tool_use`, which tool calls do I run?**

*Using client tools with Resumable Messages on the Claude API. The turn took three responses. I only need the tool calls in the last one, right?*

Looking only at the last one can miss calls. In the Resumable Messages beta, one turn can span several responses, and the earlier ones may contain tool calls as well.

When a response has no `available` token in `stop_details.resumption` and its `stop_reason` is `tool_use`, first add that response's `content` to the `assistant` message for the turn. After that, handle client tools across the entire turn. In your case, that means accounting for tool calls from all three responses.